# Worked example: reading three previews on a Managed Agents stream

A client connects to the Claude Managed Agents endpoint `GET /v1/sessions/{session_id}/events/stream` (beta header `managed-agents-2026-04-01`) with both `event_deltas[]=agent.message` and `event_deltas[]=agent.thinking`. It therefore receives previews, which are early signals about an event whose finished form, the buffered event, comes later. The ids below are shortened placeholders.

**Preview A: thinking.**

```json
{"type": "event_start", "event": {"type": "agent.thinking", "id": "sevt_A"}}
```

The opening event gives a type and an id, nothing more. Because the type is `agent.thinking`, the client expects no `event_delta`. It shows "thinking" until the buffered `agent.thinking` with id `sevt_A` arrives.

**Preview B: a message that completes.**

```json
{"type": "event_start", "event": {"type": "agent.message", "id": "sevt_B"}}
{"type": "event_delta", "event_id": "sevt_B", "delta": {"type": "content_delta", "index": 0, "content": {"type": "text", "text": "Your order "}}}
{"type": "event_delta", "event_id": "sevt_B", "delta": {"type": "content_delta", "index": 0, "content": {"type": "text", "text": "has shipped."}}}
```

An `agent.message` preview streams `content_delta` fragments. Index 0 is new in the first fragment, so it creates the entry, and the second fragment extends it to "Your order has shipped." The buffered `agent.message` with id `sevt_B` then concludes the preview, which is the normal ending. The same opening followed by zero deltas would also have been valid.

**Preview C: a message that is interrupted.** An `event_start` for `sevt_C` and one delta arrive, and then the user interrupts. The model request ends early, so no `agent.message` with id `sevt_C` is ever emitted. The request's terminal `span.model_request_end` closes the preview in its place. An error mid-stream would end the preview the same way.